While tidying a shared AWS account at a game studio, Ingrid retires an old container of agent memories on Amazon Bedrock and wants to tell the team that originally made it. Nobody remembers which team that was.

The reply to her call can help. In Claude Managed Agents on Amazon Bedrock, the beta endpoint `POST /anthropic/v1/memory_stores/{memory_store_id}/archive` returns the memory store, a named container for agent memories. In the example response, `created_by` identifies an AWS IAM role, and `backend` is of type `managed`:

```json
"backend": {
  "type": "managed"
},
"created_by": {
  "arn": "arn:aws:iam::111122223333:role/ExampleRole",
  "role_id": "AROAEXAMPLEID",
  "type": "role_actor"
}
```

With a response of this shape, Ingrid reads the role from `arn` or `role_id` and looks up its owners. The notice is informational only, since the archiving can't be undone.